# How to check what a Managed Agents session has cost so far

To see a session's spend next to its budget, read the newest `session.usage` event from the List Events endpoint of the Claude Managed Agents beta API.

**1. Request only usage snapshots, newest first.**

```bash
curl -g -G https://api.anthropic.com/v1/sessions/$SESSION_ID/events \
    --data-urlencode 'types[]=session.usage' \
    --data-urlencode 'order=desc' \
    --data-urlencode 'limit=1' \
    -H 'anthropic-version: 2026-10-21' \
    -H 'anthropic-beta: managed-agents-2026-04-01' \
    -H "Authorization: Bearer $ANTHROPIC_API_KEY"
```

**2. Read the cost.** Look at `usage.list_cost` on the returned event. It is a `BetaMonetaryAmount` holding the session's cumulative cost over all turns at public list rates. The field is optional, so handle the case where it is missing.

**3. Read the budget.** The same event has an optional `budget` field with the budget that was configured when the snapshot was taken. A null value means the session has no budget.

**4. Note the time.** Snapshots are periodic, so `processed_at` tells you the moment the numbers describe.

**5. Page back for the history.** To chart cost over time, raise `limit` (the maximum is 1000) and follow the cursor. The response includes `next_page`, an opaque string that you send back as the `page` query parameter:

```bash
curl -g -G https://api.anthropic.com/v1/sessions/$SESSION_ID/events \
    --data-urlencode 'types[]=session.usage' \
    --data-urlencode 'order=desc' \
    --data-urlencode "page=$NEXT_PAGE" \
    -H 'anthropic-version: 2026-10-21' \
    -H 'anthropic-beta: managed-agents-2026-04-01' \
    -H "Authorization: Bearer $ANTHROPIC_API_KEY"
```

Pass the cursor unchanged instead of parsing it, and stop once `next_page` comes back null, which signals that no results remain.